Adding a colleague, issuing a key, and capping spend are done in three different tools. The colleague's organization membership is managed in AWS IAM, and the API key comes from the AWS Console. The cap is a spend limit set in the Claude Console, which is also where you ask for higher rate limits. As for the spending itself, no prepaid credits are drawn down. AWS Marketplace bills it in Claude Consumption Units, the billing unit of Claude Platform on AWS.